**Why some projects or artifacts came over incomplete**

Missing items, or items that arrived in a different form, after Claude Desktop on third-party (3P) copied your old sessions can point to the app version at the time. The automatic copy of earlier third-party sessions carries projects, live artifacts, and further migrated items when it runs on version 5.11492.0 or later, and older versions bring less. A later update won't rework what was already copied. It may fill in part of what was left out.